**Q: I inherited a SingleStore database and have no idea how the tables are laid out. Can Claude Code give me an overview?**

With SingleStore's official plugin for Claude Code, the command for this is:

```
/singlestore-explore
```

It summarizes a database schema, meaning the structure of the database's tables, and the summary comes with shard keys, sort keys and indexes. This command matches the schema exploration feature that the plugin's marketplace listing names. If those terms are new to you, the same plugin includes a skill called `singlestore-knowledge`, which covers SingleStore fundamentals and performance, with shard keys, sort keys and indexes among its topics.